**Decision guide: does a task fit the Carta CRM plugin?**

Three questions help decide whether a task matches what the Carta CRM plugin is described as doing. The plugin appears among the listings in the Claude marketplace on claude.com.

**Is the information kept in, or meant for, the Carta CRM?** The Carta CRM, a customer relationship management system, is what this plugin manages. It reaches that system via the Carta CRM MCP Server, where MCP refers to the Model Context Protocol. A task about a different system falls outside the plugin's description.

**Does the task involve one of the named record types?** The marketplace listing covers six of them: contacts, companies, investors, fundraisings, deals and notes.

**Is the action one that the listing names?** Users can search records, add them, update them and enrich them.

When all three answers are yes, the task fits the description, and the user can handle it conversationally. The table pairs some illustrative tasks with the listed action and record type.

| Task | Action | Record type |
|---|---|---|
| Find a particular investor in the CRM | Search | Investors |
| Look up a fundraising | Search | Fundraisings |
| Enter a new contact | Add | Contacts |
| Record a note | Add | Notes |
| Change an existing deal | Update | Deals |
| Fill out a company's record | Enrich | Companies |

In each row the request is made in conversation, and the Carta CRM MCP Server is the path through which the plugin works on the record.